**Claude asked for a memory file that isn't there. What do I send back?**

*New to tool use here. Do I throw an exception, or is there a way to tell Claude that it failed?*

Tell Claude through the tool result. With the memory tool, your application runs each file operation and replies in a `tool_result` block. For a failure, set `is_error` to `true` and write the error message in `content`:

```json
{
  "type": "tool_result",
  "tool_use_id": "toolu_01C4D5E6F7G8H9I0J1K2L3M4",
  "content": "Error: The path /memories/notes.txt does not exist",
  "is_error": true
}
```

Each memory command has its own error messages. The wording above is what `insert` and `delete` return for a missing path. If you have implemented the text editor tool, the memory tool's error-handling patterns are similar.